**Q: We're thinking of building on Anthropic Sandbox Runtime. I'm assuming it's a finished, general release and the config format is locked in?**

That assumption is mistaken. Anthropic Sandbox Runtime (`srt`) is labeled a beta research preview. It was developed for Claude Code to enable safer AI agents, and it is being made available as an early open source preview so that the broader ecosystem can build more secure agentic systems. Its README warns that, because this is an early research preview, APIs and configuration formats may evolve. Code or settings written against it today could therefore need changes later. The project also says that it welcomes feedback and contributions.